**Q: I'm not building a coding agent. My app produces office deliverables for business users. Does Claude Fable 5 offer anything over Claude Opus 4.8 for that?**

Yes. Enterprise workflows are one of the areas where Claude Fable 5 shows improvement over Claude Opus 4.8. The work types covered are financial analysis, spreadsheets, slides, and documents, and Claude Fable 5 produces professional-grade output on them.

Two behaviors come with that quality: Claude Fable 5 follows instructions, and it stays in scope. Both matter when a user of your app asks for something bounded, such as a slide deck built from one analysis or an update to a particular spreadsheet.